Anthropic's `k12-lesson-differentiation` skill has Claude offer 3–4 iteration options in chat on the first output turn, each one short line and specific to the lesson at hand. One option must be the FA follow-up prompt from the subject reference, the file for math, ELA, science or social studies. The skill's examples are a tiered ELD layer with WIDA-banded sentence supports, IEP-goal-specific scaffolds for a named goal area, a fourth intervention tier below the prerequisite, and tightening scope to the exit ticket only.